# Practice problems: matching models to platforms under EFS

These exercises concern companies that Anthropic has approved to offer Enterprise Frontier Safeguards (EFS) to their own customers. EFS places eligible customers' safety data in a bucket that the company or the customer holds. All support below is in beta on the Messages API.

**Problem 1.** A product runs on Claude Opus 4.7 and Claude Haiku 4.5 through the Claude API. Can both serve EFS customer traffic?

*Answer.* Yes. Six 4.x models are supported on the Claude API: Claude Opus 4.8, 4.7, 4.6 and 4.5, Claude Sonnet 4.6, and Claude Haiku 4.5. Claude Models on Google Cloud (Anthropic managed) supports the same six.

**Problem 2.** How many Sonnet models from the 4.x generation does that list contain?

*Answer.* One, Claude Sonnet 4.6.

**Problem 3.** An engineer builds a spreadsheet with one row for each model named on each platform. Which platform yields no named rows?

*Answer.* Claude Platform on AWS. Its support is stated as "All models", and it's the only platform described that way.

**Problem 4.** Four platforms do name their models. Which family shows up on every one?

*Answer.* Claude Fable alone. Claude Fable 5.2, 5.1 and 5 are named for the Claude API, for Amazon Bedrock (bedrock-runtime), for Claude Models on Google Cloud (Anthropic managed) and for Claude Models on Google Cloud (Google managed).

**Problem 5.** Would the product from Problem 1 fit all four of those platforms unchanged?

*Answer.* No. Its two models are named on only two of them, so reaching all four takes Claude Fable 5.2, 5.1 or 5.